**Clickable topics in Claude's syllabus graph**

The syllabus dependency graph that Claude draws in chat is interactive. Clicking a topic opens a panel with three kinds of information: what comes before the topic, what it unlocks later in the course, and how the major textbooks treat that point in the sequence. For a macroeconomics course, those texts include Mankiw and Blanchard. Each panel works as a second opinion on one ordering choice.